Ravi maintains a code-review bot that calls the Claude API, and he wants Claude Code to try five or six speed-ups. He worries about two things: a surprise bill, and being interrupted for permission before every single test.

The `/claude-api latency-optimize` workflow handles both. Nothing billed runs without his approval. When several timing runs are needed, the workflow gets one budget approved instead of asking for a yes per run, and that budget covers every run inside it and nothing beyond it.

If Ravi names a budget up front, he gets only a one-line notice: what will run, how many requests, roughly how long, and which credential variable and base URL it will use. If he declines the spend or never answers, nothing is billed and the work continues on estimates only.